**Adding and removing plugin marketplaces in the Claude Code VS Code extension: possible? How?**

Yes, all from one tab. Type `/plugins` in the prompt box and open the **Marketplaces** tab of the dialog. A marketplace is a catalog of plugins, and the tab handles three jobs:

* **Add**: enter a GitHub repository, a URL, or a local path.
* **Update**: click the refresh icon to update that marketplace's plugin list.
* **Remove**: click the trash icon.

Read the removal prompt before confirming. It names installed plugins, and removing the marketplace can uninstall them.